**Why filtering on one rating misses some Descriptive controls**

A filter on `rating == "descriptive"` in Claude Compliance API Security posture results finds information-only controls (`descriptive`, whose attestations never appear), controls irrelevant to the organization (`not_applicable`) and controls for which a needed setting was unreadable (`not_evaluated`). It skips manual controls that nobody can attest to, which the page also labels Descriptive but the API rates `not_attested`. This Python test on one parsed control adds them through their status, `attestation_not_enabled`:

```python
shown_descriptive = (
    control["rating"] == "descriptive"
    or control["status"] == "attestation_not_enabled"
)
```